Showing another person that a course was completed is possible through a verifiable link. For the Claude Academy course Teaching AI Fluency, that link is shared from the learner's account, which is also where the award can be viewed. The link belongs to the completion badge, which arrives in the account only when the final quiz has been passed at 80% or above.